Commas, double quotes and newlines embedded in a value have to be escaped whenever Anthropic's tabular-review skill writes its results as CSV, using RFC 4180 quoting. This step comes on top of the single-quote prefix that neutralizes formula injection in untrusted cell text. Both measures are laid down in the skill's Excel Output Spec, a reference file in the corporate-legal plugin.